A to-do list that a person and Claude can both change is the idea behind `TASKS.md`, a plain markdown file used to track tasks. Neither side has exclusive control of it, since the user and Claude are each able to make edits. The instructions for working with this shared file come from the task-management skill, one piece of the productivity plugin in Anthropic's anthropics/knowledge-work-plugins repository on GitHub.